A travel writer testing a planning chat switches models in the header and wonders whether the label shows what is really running or merely repeats her click. In the road trip planner quickstart from anthropics/claude-quickstarts, it shows what is running.

Picking another model starts a new trip, which is a new Claude Managed Agents session with a `model` override on the `agent_with_overrides` selector. The header then reads the model from the session's resolved `agent` snapshot, `session.agent.model`. What she reads is what the API resolved, not what the client asked for. Her choice lasts for that session only, because the override leaves the stored agent unchanged. When she presses "New trip", the app returns to the stored agent's configured model, which is `claude-sonnet-5` in `agents/roadtrip-planner.md`.